**Unfinished tool calls and the next thread turn**

An agent may tell Claude that a tool call hasn't finished by sending a `tool_result` block marked `status: "running"`, then follow up with another block for that call. On a message thread (beta, Claude Messages API), a continue request carrying either block might come back as a 404. This is the pattern of async tools, which threads fail to support in some cases, so code that pairs the two features should be ready for that status.